# Design note: limiting which plugins Claude Code developers see

**Goal.** Developers should work with the plugins that the company supplies and meet as few others as possible.

**Rejected option: hiding `/plugin`.** Claude Code's managed settings have no key that turns off or hides the `/plugin` command. The design uses the nearest equivalent, which has three parts:

```json
{
  "strictKnownMarketplaces": [
    { "source": "github", "repo": "your-org/your-marketplace" }
  ],
  "extraKnownMarketplaces": {
    "your-marketplace": {
      "source": { "source": "github", "repo": "your-org/your-marketplace" }
    }
  },
  "enabledPlugins": {
    "code-formatter@your-marketplace": true
  },
  "disableSideloadFlags": true
}
```

`strictKnownMarketplaces` is the allowlist, and here it names only the company's marketplace. `enabledPlugins` lists the plugins the company supplies. `disableSideloadFlags` rejects flags such as `--plugin-dir`. The `extraKnownMarketplaces` entry is present as well, because the allowlist doesn't register a marketplace on a machine.

**Where the policy is entered.** These keys belong in managed settings. The plugins page under **Organization settings** in claude.ai has no way to set them.

**Gap 1: plugins turned on in claude.ai.** The keys above don't enforce the claude.ai toggles. Whatever members or the organization enable there reaches the Claude Code CLI as synced plugins, which are managed through their own controls and need a separate decision.

**Gap 2: suggestions.** The policy leaves out `pluginSuggestionMarketplaces`, the managed key that lists marketplaces allowed to suggest plugins. Omitting it doesn't silence every surface. Claude can still suggest plugins in a cloud session's conversation and in the desktop app's Code tab, whether the key is set or not. Turning those suggestions off is its own step.